**How `subject_prefix` matches `sub`**

`subject_prefix`, despite its name, performs a prefix match only when its value ends in `*`. Without the trailing asterisk, this Workload Identity Federation rule setting on Claude Platform requires the JWT's `sub` claim to match exactly. Letter case matters in both forms. A rule can also have a `claims` map, and every key in it is compared with the top-level JWT claim of the same name.